**Q: A developer's very first Claude Code session ignored the `model` we set in the admin console, though our deny rules worked. Bug?**

That's expected on a first launch without cached settings. When a developer signs in at startup, Claude Code waits up to five seconds for server-managed settings, the ones Team and Enterprise Owners configure in the claude.ai console. If they arrive in time and need no security approval, their allow, ask and deny rules apply as soon as the session opens.

That same session doesn't use the managed `model` setting, and it can start in a mode other than the managed `permissions.defaultMode`. So permission rules being enforced while the model and starting mode differ from your configuration matches the designed behavior.